The chatbot for a chain of climbing gyms speaks warmly, so its developer wrote the summary of a membership-workbook helper in the same voice: "I can help you process Excel files". A teammate proposed "You can use this to process Excel files" instead.

Neither version suits the `description` field of an Agent Skill, the frontmatter text in `SKILL.md` that Claude uses to select a Skill. The description is injected into the system prompt, and an inconsistent point of view there can cause discovery problems. That applies to first person ("I") and second person ("you") alike. Third person is always the form to use:

```yaml
description: Processes Excel files and generates reports. Use when analyzing membership spreadsheets.
```

The first sentence follows Anthropic's recommended wording, and the second adds the trigger, since a description should also say when to use the Skill.